Hiroshi builds a Model Context Protocol (MCP) server for a catering business. When it asks a user to pick a menu option through elicitation, the MCP feature whose `requestedSchema` field carries an embedded JSON schema, his schema includes `enumNames`. A colleague warns him that this property is not standard JSON Schema.

The colleague is right. As described in SEP-1613, an MCP proposal created on 2025-10-06, a related proposal called SEP-1330 (Elicitation Enum Schema Improvements) proposes deprecating the non-standard `enumNames` property in favor of patterns that comply with JSON Schema 2020-12. That work was directly enabled by SEP-1613 establishing 2020-12 as the default dialect for MCP's embedded schemas.

SEP-1613 described SEP-1330 as a proposal, so Hiroshi should check the current MCP specification and its changelog before deciding how to rewrite his enum schemas.